**We launch new agents most weeks. When the MCP server asks who's allowed under our workload authorization grant issuer, is there one ID that covers them all?**

Yes, if the server takes a workspace ID. In Claude Managed Agents, workload authorization grants (in beta, by request) have you register an issuer URL identifying your organization, and the server may also need agent IDs or a workspace ID. The ID of the workspace where the sessions run covers every current and future agent in that workspace, so it includes agents nobody has created yet. If you supply agent IDs, include every agent that calls the server in a multiagent session. An inline agent uses the identity of the session's agent.